# How to Test a Single-Server App with with_server.py

These steps follow the webapp-testing skill in Anthropic's anthropics/skills repository, which directs Claude to test local web apps with Python Playwright scripts.

**Step 1. Look up the helper's usage.** The skill bundles `scripts/with_server.py` to manage servers. Run it with `--help` first and treat it as a black box. The skill says to open its source only after trying to run it and finding that a customized solution is absolutely necessary, because bundled scripts can be very large and would pollute the context window.

**Step 2. Write the automation script.** Since the helper manages servers automatically, the script holds nothing but Playwright logic. The skill's example reads:

```python
from playwright.sync_api import sync_playwright

with sync_playwright() as p:
    browser = p.chromium.launch(headless=True) # Always launch chromium in headless mode
    page = browser.new_page()
    page.goto('http://localhost:5173') # Server already running and ready
    page.wait_for_load_state('networkidle') # CRITICAL: Wait for JS to execute
    # ... your automation logic
    browser.close()
```

Three standing rules of the skill are visible here. Chromium is always launched in headless mode, synchronous scripts use `sync_playwright()`, and the browser is always closed when the work is done.

**Step 3. Run the script through the helper.** Pass the command that starts the server with `--server` and its port with `--port`. After those options come `--` and the command to run:

```bash
python scripts/with_server.py --server "npm run dev" --port 5173 -- python your_automation.py
```

In this example the server command is `npm run dev`, the port is 5173 (the same port that the script visits), and `your_automation.py` is the file written in step 2.